**Q: `ANTHROPIC_WORKSPACE_ID` for MCP tunnel setup on Claude Platform: required or optional?**

That depends on how your federation rule is scoped. When the rule belongs to a workspace other than your organization's default, set the variable before you run the setup component:

```bash
export ANTHROPIC_WORKSPACE_ID=wrkspc_...
docker compose run --rm setup
```

Without it, the setup component falls back to the default workspace, so you can leave it out when the default is the one you want.

The choice also determines where a new tunnel lives. If you leave `TUNNEL_ID` unset and the setup component creates the tunnel, it is created in the workspace that setup is using. This applies to the programmatic access path for MCP tunnels, which are in research preview.